**No current policy text, no redraft**

A redraft is a markup of existing wording, so the current policy text has to be available first. Two conditions together lead Claude to be told to stop and ask for it: the policy library has nothing in it, and the regulatory gap being fixed names no particular policy. The user is then asked to paste the affected policy's text or point to its file. This rule is set by the `/policy-redraft` skill in the regulatory-legal plugin, found in Anthropic's claude-for-legal GitHub repository.